Platform integrations in the Anthropic TypeScript SDK are separate npm packages that reach Claude through cloud platforms, in addition to the direct Claude API served by `@anthropic-ai/sdk`. Every package supplies its own client.

| Platform | Package | Client |
|---|---|---|
| Amazon Bedrock | `@anthropic-ai/bedrock-sdk` | `AnthropicBedrockMantle`, `AnthropicBedrock` |
| Claude Platform on AWS (beta) | `@anthropic-ai/aws-sdk` | `AnthropicAws` |
| Claude Models on Google Cloud (Google managed) | `@anthropic-ai/vertex-sdk` | `AnthropicVertex` |
| Claude Models on Google Cloud (Anthropic managed) | `@anthropic-ai/google-cloud-sdk` | `AnthropicGoogleCloud` (beta) |
| Microsoft Foundry | `@anthropic-ai/foundry-sdk` | `AnthropicFoundry` |